**Why is `organization_uuid` null on my access activity?**

*I read Security posture results through the Compliance API with our parent organization's key. The call worked, yet the `compliance_api_accessed` activity has a null `organization_uuid`. Did something break?*

Nothing broke. When a request to `GET /v1/compliance/organizations/{organization_id}/security_posture` uses a key for the parent organization, the activity it records has `organization_uuid` set to `null`. A parent key is one that can name any linked organization, while a key for a single organization can name only its own.

Make your parser accept `null` in that field for parent-key requests. The organization whose controls you read is still identifiable, because the activity's `url` names it.